Some values in a Claude API response can be one of several object types, and the Anthropic Go SDK merges the fields of all those variants into a single flattened struct. An example union of `Dog` and `Cat` would hold `Owner`, `DogBreed` and `CatBreed` together. Getting the concrete variant takes a method following the pattern `.AsFooVariant()`, or `.AsAny()` where the union provides it. Message content blocks are a real case:

```go
for _, block := range message.Content {
	if textBlock, ok := block.AsAny().(anthropic.TextBlock); ok {
		fmt.Println(textBlock.Text)
	}
}
```